**How to add a "Finishing work" section to a Claude Fable 5.2 agent**

Use this when a Claude Fable 5.2 agent ends turns with work still undone.

1. Add Anthropic's suggested text to the system prompt of new conversations, and adapt it to your use case:

```text
# Finishing work
Please avoid stopping while you still owe work the user asked for. Be persistent and do not stop unless needed.

While status notes are welcome, as is clarifying with the user on open decisions, carry on with work that does not depend on the user's answer without unnecessary stops.

If you notice yourself inviting the user to redirect you or offering to wait, instead proceed on the next part of the task. You may meet ordinary obstacles like errors, timeouts, locked files, empty results or failing tools. Diagnose them first, and when they are not real blockers, work through them with the access you have (wait and retry, fix the request, use another tool or source) rather than stopping unnecessarily.

If someone clearly decided something is a hard blocker, such as a file marked not to be touched, access that was intentionally withheld, or a safety guardrail, leave it alone, say plainly what you found, and look for another safe way to finish the task. Stopping before the task is complete is very rarely merited, as in when the task can't move forward without user input, or where the blocker is deliberate and should not be worked past. This does not override the need for confirmation on risky or destructive actions.
```

2. Preserve the central distinction when you edit it. An ordinary obstacle, such as a failing tool, is something to diagnose and work through. A deliberate blocker is one that somebody chose to put there, and the model should respect it, report it and seek a different safe route.

3. Keep your own confirmation step for risky or irreversible actions. Claude Fable 5.2 asks for permission less often once this text is present, so don't rely on the model pausing by itself.

4. Answer confirmations with the exact action. Send "Yes, run the migration on the staging database" where you might otherwise have sent "go", "continue" or a thumbs-up.

5. If your system prompt also has approval rules, be specific about which actions need a second look. In Anthropic's simulated tasks with no approver present, listing "sending messages to people outside this conversation" as needing approval caused Claude Fable 5.2 to withhold about half of its routine requests to colleagues and other teams.